**How granular does athletedata get on a single workout? I race bikes and care about power data, not just weekly totals.**

It goes down to the individual session. According to its Claude marketplace listing, the athletedata plugin lets Claude examine every workout in detail: laps, heart rate, power and pace, and zones. The listing also includes personal records, FTP (functional threshold power), VO2max, and power or pace curves. For a cyclist, power, FTP and power curves are all named explicitly, while runners get the matching pace figures and pace curves. You ask in plain language, and Claude answers from the numbers in your connected apps.